Tool definitions tell Claude which functions it may call, and on the Claude API they are billed as input. Each definition travels in the `tools` parameter, and its name, description and schema all count among the input tokens of the request. In this Python example, the `get_weather` name, the description sentence and the `input_schema` object each add tokens.

```python
tools = [
    {
        "name": "get_weather",
        "description": "Get the current weather for a given location.",
        "input_schema": {
            "type": "object",
            "properties": {"location": {"type": "string"}},
            "required": ["location"],
        },
    }
]
```